**Keeping videos in step with arrivals and departures in a Zoom web session**

As participants come and go, an app on the Zoom Video SDK for Web updates the videos it shows. For a newcomer, it fetches the user list through `client.getAllUser()` and renders those whose `bVideoOn` flag is true. For someone who left, it reads the user ID from the first payload entry and detaches that video. The video-sdk/web skill in the Zoom plugin, part of Anthropic's knowledge-work-plugins repository, ties these two steps to the `user-added` and `user-removed` events.

```javascript
client.on('user-removed', (payload) => {
  // Participant left - clean up their video element
  stream.detachVideo(payload[0].userId);
});
```